**Timeline: one week with an agent and its sessions**

The log below follows a documentation-writing agent in Claude Managed Agents and notes what changes and what stays.

**Monday, setup.** The developer confirms the beta header, `managed-agents-2026-04-01`, and works on the Claude API. The beta is also offered on Amazon Bedrock, Claude Platform on AWS and Claude Models on Google Cloud (Anthropic managed). On Amazon Bedrock, some agent-definition behavior works differently.

**Monday, creation.** The create response returns an `id`, `"type": "agent"`, `"version": 1`, and the fields `created_at`, `updated_at` and `archived_at`. As in the documented example, `archived_at` is `null`. The agent's `model` is `{"id": "claude-opus-5-6", "effort": "high"}`.

**Wednesday, an update.** The developer changes the agent's system prompt. An update that changes the agent increments `version`, which now reads 2.

**Thursday, an experiment.** One session overrides `model` with `{"id": "claude-opus-5-5", "effort": "high"}`. The effort level is repeated on purpose: the override replaces the agent's `model` object in full, and the agent's own `effort` does not carry over. The agent is unmodified. `system`, `tools`, `mcp_servers` and `skills` can be overridden for a single session as well.

**Friday, cleanup.** The transcripts from the week's sessions still exist, including Thursday's. A session is a stateful resource whose transcript persists until the developer deletes it. Claude Managed Agents is not eligible for zero data retention (ZDR), apart from self-hosted Managed Agents under Legacy ZDR.